Anthropic's checklist for effective Skills is a final review to run before sharing an Agent Skill, a directory of instructions and scripts for Claude built around a `SKILL.md` file. The list has three parts. Core quality looks at the description, the length of `SKILL.md`, how files are structured and how the text is worded. Code and scripts covers error handling, package dependencies, file paths and validation steps. Testing covers evaluations, the models the Skill was tried on, real usage scenarios and, where applicable, team feedback.